**We want a Python rule that accepts or rejects tool calls in Claude Managed Agents, MCP tools included. What do I check for, and what goes back to the session?**

A paused call is an `agent.tool_use` or `agent.mcp_tool_use` event whose `evaluated_permission` is `"ask"`. Your reply is a `user.tool_confirmation` event that puts the paused event's ID in `tool_use_id`:

```python
if (event.type == "agent.tool_use" or event.type == "agent.mcp_tool_use") and event.evaluated_permission == "ask":
    client.beta.sessions.events.send(
        session_id=session.id,
        events=[{
            "type": "user.tool_confirmation",
            "tool_use_id": event.id,
            "result": "allow" if approve(event) else "deny",
        }],
    )
```

The rule belongs in `approve()`, a function that you write. It can apply your own logic or ask a person. If the run is unattended, it should deny, and it should never allow every paused call.